**Questions about replacing agent history with a summary on the Claude API**

*What is compaction?* It is the server-side edit that summarizes a conversation and continues from the summary.

*The platform offers two forms. Which is preferred?* Where on-demand compaction is available, Anthropic's docs prefer it to the form that fires at a token threshold. The Compaction documentation page gives the current status and the platforms that offer it, so check it for the platform in use.

*Can a few extra lines be appended to the default summarization prompt?* A custom `instructions` string does not append. It takes the place of the default prompt entirely. A string that says only "keep the ticket number" drops the default prompt's guidance on what else to keep. Write the string so that it preserves the task-critical state that the default would have kept, along with whatever the application adds.

*Is the summarization step free?* No. The call that produces the summary is billed like any other request. It is reported under `usage.iterations`, so cost tracking should read that field.

*Can the application write its own summary on the client instead?* It can, with a restriction on models that run the preserved-thinking check, which compares the conversation as sent and counts client-side trims as edits. On those models two client-side reductions stay valid. The first is a compaction that replays nothing earlier, so that one summary message stands in for the history. The second is a prune of old content after which the client drops every later thinking block. The second option costs the reasoning that those blocks contained.